Claude Haiku 4.5 resolved the hardest technical challenge at Yoodli, an AI roleplay platform: the tradeoff between intelligence and latency. Earlier small models didn't meet the bar for realistic conversation, so the team had chosen Claude Sonnet for its stronger conversational intelligence. It then engineered around the latency by optimizing time-to-first-token and building fallback strategies to keep voice conversations feeling natural. CTO Derek Sessions said, "We're finally able to achieve the right balance of strong conversational intelligence and low latency for real-time practice."